Some applications built on the Claude API want Claude to call several tools in parallel, and others want that behavior turned off. Both choices are possible, because a developer can either enable or disable such calls. Claude Platform covers this under the name parallel tool use, which is also where formatting, message-history guidance and troubleshooting for these calls are found.